**Shortening a long conversation without losing recent reasoning**

A developer whose conversation has grown long may want to replace early turns with a summary while Claude retains the reasoning from its latest turns. With a preserved thinking model such as Claude Sonnet 5.5 or Claude Haiku 5.5, a change to an earlier message can invalidate the thinking after it. The route that keeps recent thinking is to let the Claude API produce the summary itself, delete the summarized messages, and open `messages` with the returned compaction block. This feature is on-demand compaction, and its conditions for kept thinking must be met.